**Version mismatch in scArches mapping**

Version mismatch, as listed in the scArches reference of the scvi-tools skill in Anthropic's bio-research plugin, arises from running a different scvi-tools version than the one behind the reference model. scArches maps new single-cell data onto a saved, pre-trained reference model. The fix is to use the same scvi-tools version that was used to train that reference. The installed version can be printed with:

```python
import scvi
print(f"scvi-tools version: {scvi.__version__}")
```